A helpdesk technician at an insurance broker is writing the internal procedure for escalating Claude problems. His company is on the Claude Enterprise plan, he holds the Admin role, and his draft says that every issue goes out under his own account so that it gets priority handling. The relevant feature is Prioritized Support routing, and his draft doesn't match its conditions. It is available only on the Claude Enterprise plan, and only to Owners and the Primary Owner. Users and Admins do not have it. For priority routing, the procedure should name an Owner or the Primary Owner as the contact for support, or one of them can modify his role to Owner. An organization on the Team plan does not get Prioritized Support routing for any role.